**An unfamiliar error in a code review bot**

A developer points her pull request review bot at Claude Mythos Preview. For small diffs, the bot asks the model to skip reasoning by sending `thinking: {"type": "disabled"}`. The Claude API returns a 400 `invalid_request_error` whose wording differs from what she has seen on other models:

```text
"thinking.type.disabled" is not supported for this model. Thinking defaults to adaptive mode when not specified; use "thinking.type.enabled" with "budget_tokens" for extended thinking.
```

Claude Mythos Preview has thinking always on, so it can't be disabled. The message mentions `enabled` and `budget_tokens` because Claude Mythos Preview is the only always-on model that accepts extended thinking.

Her fix matches the one for any other always-on model. She removes the `thinking` field, which puts the model in adaptive mode. To make small-diff reviews cheaper or quicker, she lowers the effort level in `output_config.effort`.